Configurations ready to commit to a repository on the same afternoon are what Anthropic says attendees take away from its hands-on training for everyday Claude Code users. In Anthropic's words to participants, "You'll work in a real codebase the whole time and leave with configurations you can commit to your repos that same afternoon." The workshop making this promise is "Claude Code: Advanced."